Showing Claude a sample deliverable, either as an upload or as a file in a connected drive, lets it pick up structure, emphasis and formatting straight from the example. This helps when building or refining a Claude plugin. Other shared material is sorted by Claude into the plugin part where it belongs. What the team knows, the judgment calls it makes and the tasks it repeats turn into skills, while the places its data comes from turn into connectors, the links between Claude and the team's tools.